# The sector-overview skill: what it is and how it runs

Anthropic's GitHub repository anthropics/financial-services contains a market-researcher agent plugin, and one of that plugin's skills is `sector-overview`, defined in `plugins/agent-plugins/market-researcher/skills/sector-overview/SKILL.md`. Its job is to create comprehensive landscape reports on an industry or sector. A report covers four subjects: market dynamics, competitive positioning, key players and thematic trends. The skill is intended for client requests, sector initiations, thematic research pieces and internal knowledge building.

The work proceeds in six steps, in this order:

1. **Define scope**, which fixes what the report covers.
2. **Market overview**, which sizes and describes the market.
3. **Competitive landscape**, which profiles the leading companies.
4. **Valuation context**, which sets out the multiples at which the sector trades.
5. **Investment implications**, which identifies opportunities, debates and catalysts.
6. **Output**, which assembles the deliverables.

At the final step there are two deliverables. The main one is either a Word document or a PowerPoint, and it holds a market overview and sizing, a competitive landscape map, a company comparison table, a valuation summary and key charts of market growth, share trends and valuation history. The second is an Excel appendix carrying detailed company data.

Charts are described in the skill as essential, and three types are named: a market size waterfall, a competitive positioning matrix and a valuation scatter plot.

The repository's README adds a condition that covers all its agents. They draft analyst work product for review by a qualified professional, they do not make investment recommendations, and every output is staged for human sign-off.